A language-tutoring startup has its Kubernetes pods ready with cluster-signed tokens. The remaining step is telling Anthropic to trust them, and the developer doesn't know where to begin or what access she needs.

The Claude Console has a wizard for Workload Identity Federation (WIF). She opens the Workload identity page at `platform.claude.com/keys/workload-identity`, clicks **Connect workload**, and selects the **Kubernetes** tile. The wizard then creates three resources: it registers the federation issuer (the cluster that signs tokens), creates an Anthropic service account, and creates a federation rule that matches tokens to that account.

She needs permission to create service accounts, federation issuers and federation rules in the Claude Console for her Anthropic organization. If the startup would rather script the setup, the same values can be sent to the Admin API instead of being entered in the wizard.